For workspaces, Claude Platform documents three operations for API use: create, list and archive. Member management for workspaces is documented for API use as well. All of it appears at `https://platform.claude.com/docs/en/manage-claude/workspaces.md`, one of the pages in the Admin API group that deals with organization management.